**Disabled built-in tools**

**Disabled built-in tools** is a field on the **Capabilities** page under **Organization settings > Desktop 3P** in the Enterprise Admin Console. Claude, running in Claude Code in the terminal, can't use any tool that an administrator lists there. One version caveat applies: in Claude Code 2.1.358 and earlier, a web tool that is set to **Code only** isn't removed.